**Admitting plugin MCP servers by URL**

To let marketplace plugins and user-installed plugins connect MCP servers in Code sessions only at approved URLs, an administrator of Claude Desktop on 3P needs an allowlist that each server's URL is matched against. That list is the `allowedPluginMcpServers` key. Setting it has a second effect: servers that users add for Claude Code themselves, through `claude mcp add`, `~/.claude.json` or a project's `.mcp.json`, stop loading in Code sessions.